On a Monday morning, mobile developer Kwame sends his first prompt of the week in Claude Code and is blocked with the words `spend limit unavailable`. He is sure that he has spent almost nothing and starts drafting a request for a bigger allowance.

The message says nothing about how much he has spent. Kwame's company connects Claude Code through a Claude apps gateway, which enforces spend caps set by its operator. `spend limit unavailable` means that the gateway couldn't read its spend records and blocked the request without checking his cap at all. That sets it apart from `spend limit reached`, which means that a cap was actually hit. If the message keeps appearing, Kwame should tell his gateway operator about it.